**Single-cause diffs and their pass condition**

A single-cause diff is a code change that addresses exactly one cause, or one attribution line, in a Claude API preserved-thinking migration. An attribution line is one edit to sent history as printed by `prefix_diff.py`, for instance `system[0] changed at char 78`. Keeping the scope that narrow makes a revert clean and lets any measured effect be credited to that change. The pass condition is equally narrow: rerun `prefix_diff.py` on the first-break pair (the requests where the conversation's `thinking` blocks first became invalid) and confirm that the targeted line is gone.